**Q: Set `modernLogLevel` to `info` on a server in my MCP Inspector catalog. No effect. Why?**

Check `protocolEra` on the same entry. `modernLogLevel` is the per-request log level that the MCP Inspector stamps on modern connections, and legacy connections ignore it. `protocolEra` accepts `legacy`, `auto` or `modern` and defaults to `legacy`, so an entry that leaves it out connects as legacy. This entry sets both fields:

```json
"my-modern-server": {
  "type": "http",
  "url": "https://api.example.com/mcp",
  "protocolEra": "modern",
  "modernLogLevel": "info"
}
```

When `modernLogLevel` is omitted, it defaults to `debug`. It also accepts `off`.